A seller reviewing a qualified list is meant to see the Strong-fit rows first, along with counts. The table has six columns: Name / Company, Identifier, In CR?, Fit, Why and Proposed action, with CR short for Common Room. Fit takes one of the ratings Strong, Possible, Poor or Unknown. Claude is given this layout in step five of List Mode, the list-qualifying part of the prospect skill in the Common Room plugin.